**Six settings levels for "on or off" and for the environment**

Whether Claude is on, and which environment its sessions run in, are each decided by the nearest settings level that sets them. Six read-only nested attributes represent those levels in the Anthropic Terraform provider's `anthropic_beta_claude_tag_slack_workspaces` data source (public beta): `slack_workspace`, `slack_channel`, `slack_parent_channel`, `slack_grid_channel`, `slack_default` and `default`. The full set appears twice for these two settings, once under `items.sources.enabled` and once under `items.sources.environment_id`.

```
items.sources.environment_id.default
items.sources.environment_id.slack_channel
items.sources.environment_id.slack_default
items.sources.environment_id.slack_grid_channel
items.sources.environment_id.slack_parent_channel
items.sources.environment_id.slack_workspace
```